At a software consultancy, Rahul maintains a shared HTTP client that only forwards headers on an approved list. A colleague wants to list tunnels through it, so Rahul has to know which Anthropic headers to allow.

The List Tunnels endpoint of the Claude API, `GET /v1/tunnels`, accepts three of them: `anthropic-version`, `anthropic-beta` and `anthropic-workspace-id`, the last being an optional string. The one that cannot be dropped is `anthropic-beta`, which must include `mcp-tunnels-2026-06-22` for the Tunnels API to be used. A typical request sends these two lines alongside its `Authorization` header:

```
anthropic-version: 2026-10-21
anthropic-beta: mcp-tunnels-2026-06-22
```

Rahul adds all three names to the approved list and sets the beta value for tunnel calls. He also tells his colleague that the Tunnels API is in research preview and may change without a deprecation period.